BM25 lexical search, reranking results and contextual retrieval each have a lesson on Claude Academy, as does a multi-search RAG pipeline. Earlier lessons in the same group cover text chunking strategies, text embeddings, the full RAG flow and implementing that flow. RAG stands for Retrieval Augmented Generation, which is also the title of this part of the course "Claude with Amazon Bedrock".